Adding security controls after an incident is more expensive than building them now, in Anthropic's assessment. This cost argument is directed at security leaders, and it comes with two other points: compliance deadlines are described as real, and the threat landscape as moving. Anthropic makes the case in "From principles to practice", part of its guide to securing agent deployments, "Zero Trust for AI Agents".